**One Claude model/effort/thinking combination looked quick in screening but costs well over our per-task ceiling. Does it still earn a run on the entire eval?**

No. In a Claude latency sweep, a configuration that measures above the cost limit per task by more than the noise is marked "above your cost limit" and gets no full pass. A cost within the noise of the limit counts as within it.

The configurations still in run the full eval. From those, the search carries forward the best one within the cost limit, the best one at no more than today's cost where that is a different configuration, and every configuration tied with either. Tied means your test for a difference in seconds can't separate them.